Retina displays on macOS need one extra correction in a Claude API computer use application. Their device pixel ratio is 2, so a captured image has twice the resolution of the logical screen coordinates. Two fixes are available, and the application picks one. It can downscale the screenshot by 2x before sending it to Claude, or it can send the full image and halve the coordinates that Claude returns before it issues the click.